The `build-zoom-rest-api-app` skill, part of the partner-built Zoom plugin in the anthropics/knowledge-work-plugins repository, provides two troubleshooting guides for the Zoom REST API. Common Errors (`troubleshooting/common-errors.md`) deals with HTTP status codes, Zoom error codes and error response formats. Common Issues (`troubleshooting/common-issues.md`) deals with rate limits, token refresh, pagination pitfalls and gotchas.